Two colleagues at a chess-training site disagree. One says Claude Fable 5.1 and Claude Fable 5 cost the same. The other ran the site's annotator on both, with one large opening database at the start of every prompt, and saw different totals.

Both are partly right. Per million tokens (MTok), the two models charge $10 for base input, $50 for output, $12.50 for writing a prompt prefix to the 5-minute prompt cache and $20 for writing it to the 1-hour cache. Claude Mythos 5.1 and Claude Mythos 5, which are limited availability, share those four rates.

Only reading from the cache differs. Cache hits and refreshes cost $0.25 / MTok on Claude Fable 5.1 and Claude Mythos 5.1, and $1 / MTok on Claude Fable 5 and Claude Mythos 5. Reading 100 million cached tokens comes to $25 versus $100.